**Gateway and `/data` in Agent SDK hosting**

The gateway and the `/data` directory are two parts of the architecture in the Claude Cookbook's Claude Agent SDK hosting guide (May 22, 2026). Callers go through the gateway to reach the agent container, and the gateway handles authentication, which is explicitly not the agent's job. The agent container, which talks to the Anthropic API, persists its sessions (saved conversations) to `/data`.